**Q: I've sat through plenty of courses that left me with nothing but notes. If I take Claude Academy's AI course for scientists, do I end up with anything usable?**

A: You build three things in AI Fluency for Scientists (beta). One is a workspace where Claude already knows your research, so you stop explaining it. Another is an agent, meaning an AI that you hand a whole workflow, which finds the new papers in your field and reports to you every week. The third is a five-task benchmark, a repeatable test that shows whether a new model is better at your own work. All three are built around your research, your field and your tasks.